**`claude_tag`, `claudeTag` and `ClaudeTag`: SDK and CLI entry points**

`client.beta.organization.claude_tag` is the default SDK path to the Claude Tag API (beta, Claude Enterprise organizations only). Several languages spell it their own way, and the `ant` CLI has an equivalent:

```text
TypeScript  client.beta.organization.claudeTag
C#, Go      client.Beta.Organization.ClaudeTag
Java        client.beta().organization().claudeTag()
PHP         $client->beta->organization->claudeTag
Rust        client.beta().organization().claude_tag()
ant CLI     ant beta:organization:claude-tag
```

Calls made through an SDK or the CLI get their `anthropic-version` and `anthropic-beta` headers automatically, so application code doesn't need to add them.